**Q: I reach my dev box through several jump hosts, and one of them asks for a one-time code. When my SSH session in Claude Desktop's Code tab drops on my Mac, it hardly tries to reconnect anymore. Why?**

That behavior came with Claude Desktop v5.1231.0 (2026-11-10), which changed SSH Code sessions on Mac and Linux that sit behind several jump hosts. After the change, once a jump host has asked you for a password or code in that version, a dropped session no longer redials it over and over. The session retries rarely and tells you to sign in. When you see that message, sign in rather than waiting for a quick automatic redial.